Opening a new Claude Code tab in VS Code programmatically became possible with version 2.1.72 on March 10, 2026. The caller could supply a `prompt` query parameter, a `session` query parameter, or neither, since both were optional. The entry point for this was a URI handler registered at `vscode://anthropic.claude-code/open`.